Trading desks, engineering and core business functions at one large investment firm were all using Anthropic's products as of August 2026. Anthropic reported this broad use of Claude and Claude Code in its article of August 6, 2026, and noted that the firm had adopted both early. The firm is Millennium, Anthropic's partner on a digital risk analyst.